On the chairlift, a developer of a ski resort's lift-status app opens the side menu of the Claude mobile app and types a few words to jump to a project. His phone has the latest release, so he assumes that this text is handled like his chat content, under the resort's own key.

That assumption is wrong. In a Claude Enterprise organization with a customer-managed encryption key (CMEK), chat content is encrypted with the organization's key, but the search panel in the mobile apps' side menu is one of the boxes that look up items by name. It sends the typed terms in the request URL, so they might be recorded in logs outside the customer's key.

The versions he has in mind, Claude for iOS 1.260916 and Claude for Android 1.261123, keep chat search terms out of the URL. The side menu panel is a separate case.